Why would input charges still include reasoning after an application has told Claude to stop thinking? On the Messages API, an off value governs how Claude answers the request, on models that accept one. It doesn't make the retained history free. Any thinking blocks that the conversation keeps from its earlier turns continue to be billed as input after the change to `thinking.type`, so a cost estimate for switching mid-conversation needs to count them.